Grafana Cloud is a fully managed open observability platform, and Elastic is observability built on open source. Anthropic names both as partners that accept Claude OpenTelemetry traces. Those traces come from the Claude API and the Anthropic SDK and cover Messages API requests, tool uses, and Managed Agents sessions. Grafana Cloud and Elastic are two of 19 listed partners, and any other platform accepting the OpenTelemetry Protocol (OTLP) is also a valid destination.